A freelance IT consultant is setting up a dental supply client's marketing tools and needs to know which address the scheduling calls go to and what kind of credential to prepare. For HubSpot social staging, which places scheduled posts in the HubSpot campaign queue, the social-content-engine skill in Anthropic's Small Business plugin uses the base URL `https://api.hubapi.com`. Paths such as `/marketing/v3/campaigns` and `/marketing/v3/social/posts` are called against that base. Authentication is by Bearer token, and the skill accepts either of two kinds: an OAuth 2.0 token or a private app token. The consultant should also confirm the client's plan, because this path requires HubSpot Marketing Hub Professional or higher; without it the skill falls back to a scheduling CSV.